The per-image limit on Amazon Bedrock and Amazon Bedrock (bedrock-runtime) is 5 MB for images sent to Claude through the Messages API. It is defined on the base64-encoded image, the text form that gets embedded in the request body. A validation step should therefore measure the output of the encoding and compare that figure with 5 MB. Both platforms accept only base64 sources and also allow a lower total request size, which is a separate constraint from this one.